**Q: 401 `authentication_error` from the Claude API in the browser. Same key works from my server. Is the key bad?**

Read the error message before replacing the key. If it begins `CORS requests are not allowed for this Organization`, the credential is valid, and an organization or workspace setting is blocking browser requests. The Claude API reports that block as a 401 `authentication_error`.

Settings that cause it include Legacy zero data retention (Legacy ZDR) and HIPAA readiness. Sending `anthropic-dangerous-direct-browser-access: true`, the header that direct browser calls require, doesn't get past it, and no Claude Console setting overrides it. Your server call is unaffected if it has no `Origin` header, which server-side HTTP clients normally omit. Make the call from your back end.